A freelance consultant has installed the partner-built Zoom plugin for Claude from Anthropic's knowledge-work-plugins repository. He knows it contains a broad reference on choosing between Zoom products, and he wants to know what kind of question it is attached to and whether he is meant to call it himself.

The answer is in the frontmatter, the metadata block at the top of the `zoom-general` skill file. The skill is marked `user-invocable: false`, and it lists trigger phrases:

```yaml
name: zoom-general
user-invocable: false
triggers:
  - "zoom integration"
  - "getting started"
  - "which zoom sdk"
  - "zoom platform"
  - "choose zoom api"
  - "zoom scopes"
  - "marketplace"
  - "cross-product"
  - "apis vs mcp"
  - "api vs mcp"
```

The triggers match the skill's role as background reference for cross-product Zoom questions. For something to start explicitly, the plugin's README lists slash workflows such as `/start` and `/debug-zoom`.